After an hour fixing typos across a documentation site, technical writer Deshawn notices that he made every edit on main. He needs the work proposed for review, and he asks a colleague what Anthropic's Claude Code command for this job would tell Claude to do in his position.

The commit-push-pr command, kept in the anthropics/claude-code repository at `.claude/commands/commit-push-pr.md`, gives Claude four steps to carry out based on the current changes:

1. Create a new branch if on main.
2. Create a single commit with an appropriate message.
3. Push the branch to origin.
4. Create a pull request using `gh pr create`.

The first step is conditional, and Deshawn's case meets the condition because he is on main. The second step asks for one commit, so under these instructions his scattered fixes would be committed together before the push and the pull request.